"We told the API to drop old tool output, so why did spend go up?" wonders the engineer behind a ski-resort operations agent that polls lift and snow reports all day on the Claude API. The feature in use is context editing, which clears old tool uses or thinking from the conversation. It works against prompt caching: every clearing pass rewrites the cached conversation. In the run measured for the Claude Platform docs, context editing cost more than it saved. Its purpose is to free space in the context window, so the engineer should keep it only if the agent's sessions need that room. In that case, a high trigger and a few large clears limit the rewrites. For a lower bill on long sessions, compaction is the candidate, though it pays only when sessions are long enough to need it.